**Self-test: where advice arrives and where memories live on Claude Platform**

These questions cover two features: the advisor in Claude Managed Agents, a second model that an agent can consult, and the memory tool of the Claude API, which keeps files across conversations. Answer each one before reading the reply.

**1. An engineer wants an advisor in a Managed Agents session. Does it go in a tool definition?**
It does not. The advisor is the `advisor` member of the agent's `multiagent` block, written as `{"type": "enabled", "model": ...}`.

**2. Which options of the Messages API advisor tool (beta) are missing there?**
Managed Agents has no `max_uses`, `max_tokens` or `caching` option for its advisor.

**3. A dashboard should display the advice given during a Managed Agents session. What does it read?**
It reads thread events from the session's event stream. The `advisor_tool_result` blocks that the Messages API advisor tool returns are not the delivery channel in Managed Agents.

**4. Which commands does the memory tool support?**
There are six: `view`, `create`, `str_replace`, `insert`, `delete` and `rename`.

**5. Which directory do those commands act on?**
They operate on files in `/memories`.

**6. What has to happen before user data is written to memory files?**
Data privacy regulations, such as GDPR and CCPA, should be checked first, because personally identifiable information (PII) needs caution once it is persisted. Secrets fall under a stricter rule: API keys, passwords and tokens never belong in memory files.